Three message types are grouped under one name in the beta version of the Claude API's Messages reference. They are the user type `BetaUserMessageParam`, the assistant type `BetaAssistantMessageParam` and the system type `BetaSystemMessageParam`. The union that accepts any one of them is called `BetaMessageParam`, and it is defined in the reference for the Create a Message endpoint, `POST /v1/messages`.